Five space aggregators can open a Datadog metric query: `avg`, `sum`, `min`, `max` and `count`. After the aggregator and a colon come the metric name, tag filters in braces, a `by {group}` clause and a `.rollup(method, interval)` call. Functions like `ewma_10()`, `diff()` and `rate()`, and arithmetic like `a / b * 100`, work the same way as in Datadog's UI. The datadog-api skill in Anthropic's claude-tag-plugins repository sums up this metric query syntax as `space_agg:metric.name{tag:val, tag2:val2} by {group}.rollup(method, interval)`.